**Decision guide: picking Zoom Meeting SDK controllers for a webinar app**

When building a webinar app on the Zoom Windows Meeting SDK, each requirement maps to a controller, a singleton fetched from the meeting service by a getter method. Note which ones are Windows-only.

**Do you need to manage who is present?** These three work cross-platform. Use `IMeetingWebinarController` (`GetMeetingWebinarController()`) for webinar-specific controls and panelists, `IMeetingParticipantsController` (`GetMeetingParticipantsController()`) for the user list, renaming, removal and roles, and `IMeetingWaitingRoomController` (`GetMeetingWaitingRoomController()`) to admit or deny users and change waiting room settings.

**Should the audience take part?** Everything here is Windows-only. Webinar Q&A belongs to `IMeetingQAController` (`GetMeetingQAController()`), polls and quizzes to `IMeetingPollingController` (`GetMeetingPollingController()`), and emoji reactions to `IEmojiReactionController` (`GetMeetingEmojiReactionController()`). A collaborative whiteboard comes from `IMeetingWhiteboardController` (`GetMeetingWhiteboardController()`), and in-meeting document sharing from `IMeetingDocsController` (`GetMeetingDocsController()`).

**Will attendees follow in text, another language or sign language?** Choose among three Windows-only controllers: `IClosedCaptionController` (`GetMeetingClosedCaptionController()`) for closed captions and live transcription, `IMeetingInterpretationController` (`GetMeetingInterpretationController()`) for language interpretation channels, and `IMeetingSignInterpretationController` (`GetMeetingSignInterpretationController()`) for sign language interpretation.

**Must the event reach people outside the Zoom app?** The options are again Windows-only. Stream to YouTube, Facebook or a custom RTMP destination with `IMeetingLiveStreamController` (`GetMeetingLiveStreamController()`). Handle PSTN dial-in and dial-out with `IMeetingPhoneHelper` (`GetMeetingPhoneHelper()`). Integrate H.323/SIP room systems with `IMeetingH323Helper` (`GetH323Helper()`).